Sofia's laptop died, and with it the working folder for a skill her design studio uploaded in the spring. She wants the content of that particular edition back. In her Rust code she types `client.skills().versions()` and sees only `create`, `retrieve`, `list` and `delete`.

The call she needs is on the beta client of the Anthropic Rust SDK. `client.beta().skills().versions()` has a fifth method, `download(VersionDownloadParams)`, which the non-beta `client.skills().versions()` does not list. It sends `GET /v1/skills/{skill_id}/versions/{version}/content` and, when awaited, returns a `ByteStream`.

```rust
// params: VersionDownloadParams
// returns ByteStream
client.beta().skills().versions().download(params).await
```

The path names both the skill and the version, so Sofia needs the `skill_id` and the `version` she wants. `retrieve` on the same client returns a `BetaSkillVersion` and uses the path without `/content`.